It is late on release day, and Kwame, a release manager, has a report in front of him. Claude clicked through the application's screens and marked four checks as passed and one as failed. He is tempted to forward the report and decide on the release without opening the app.

The report came from computer use, the feature that lets Claude control a desktop environment, run test cases and document the results. One step remains after any such run: review Claude's findings and verify important results manually.

For Kwame, that means reading the details of what passed and failed, then repeating the failed scenario himself to see the problem. He also tries by hand the passed checks that matter most for the release. Computer use saves time and gives consistent, documented results, and his own check confirms the ones he depends on.